**Anatomy of `https://docs.abc123.tunnel.anthropic.com/mcp`**

A connector URL is the address that an Owner enters in claude.ai to reach an MCP server through a Claude Enterprise MCP tunnel. It is built from three parts in order: the route name, the tunnel domain, and the server's path.

```
https://docs.abc123.tunnel.anthropic.com/mcp
```

Here `docs` is the route name, `abc123.tunnel.anthropic.com` is the tunnel domain, and `/mcp` is the path. Take the real domain for your tunnel from the tunnel's page, where it is displayed.